Nimble, the web data toolkit plugin in the Claude marketplace, connects to Nimble's cloud infrastructure in two ways: via MCP and via the Nimble CLI. According to its listing, the plugin also comes with pre-built agents covering 50+ popular websites. These agents perform structured data extraction out of the box, so a user does not have to create an extractor first for a site that they already cover.